The `UpdateSession` action is what AWS IAM checks on Claude Platform on AWS for these six routes:

```text
POST   /v1/sessions/{id}
POST   /v1/sessions/{id}/events
POST   /v1/sessions/{id}/resources
POST   /v1/sessions/{id}/resources/{id}
DELETE /v1/sessions/{id}/resources/{id}
POST   /v1/sessions/{id}/threads/{id}/archive
```

Its name starts with `Update`, so the wildcards `aws-external-anthropic:Create*`, `Delete*` and `Archive*` do not match it. A policy denying those wildcards leaves a principal free to send events, add or delete session resources, and archive session threads.